**Talk, halt, grade: which events steer the agent?**

*Setting tool replies aside, what are my levers for directing an agent in Claude Managed Agents? Short version please.*

Three events steer the work, and all of them go to `POST /v1/sessions/{id}/events`:

- `user.message` gives the agent a message from the user, such as a request to draft release notes.
- `user.interrupt` interrupts the agent while it is running, for example when the user realizes the draft targets the wrong release.
- `user.define_outcome` starts an iterate loop that is graded against a rubric, which suits work with stated criteria for the finished result.

Pick by intent: saying something calls for `user.message`, cutting into a run calls for `user.interrupt`, and rubric-graded iteration calls for `user.define_outcome`.